Grace has joined a university research computing group and inherited several notification receivers. One of them never hears about a certain kind of event, and she suspects it was never subscribed to that kind.

She can confirm this from Terraform. The `anthropic_beta_organization_webhooks` data source, included in the public beta Anthropic Terraform provider, gives each webhook endpoint an `enabled_events` attribute. It is a Set of String listing the event types delivered to that endpoint. If the type Grace expects is missing from the set, it is not among those delivered there.

To be sure she is looking at the right entry, she uses `id`, a String holding the ID of the webhook endpoint. That helps when `name` is blank, since the label is an empty string when none was given. Both `enabled_events` and `id` are read-only in this data source.